**`DIRECT` in a PAC answer and local Code sessions**

`DIRECT` in a PAC (proxy auto-configuration) script's answer can leave a local Code session in Claude Desktop on 3P with no proxy. Three conditions must hold. The script answers with one proxy and `DIRECT` for both the inference endpoint and an ordinary website, that proxy accepts no connection, and the inference endpoint accepts a direct one. The session then connects directly to every host, including hosts that the script sends only through the proxy. Leaving `DIRECT` out of the script's answer for the inference endpoint keeps Code sessions behind the proxy.